Hannah, chief technology officer of a startup deploying AI agents, has room in her plan for only a few security upgrades. She wants defenses that stop an attacker outright, not ones that only slow a patient attacker down.

Anthropic's guide on Zero Trust for AI agents offers a test, "impossible, not tedious," which asks whether a control makes an attack impossible or just tedious. According to the guide, the controls that survive this test share a pattern: hardware-bound credentials, expiring tokens, cryptographic identity, and network paths that do not exist rather than paths that are merely inconvenient.

The guide contrasts these with friction-based measures such as rate limits and SMS-based MFA (multi-factor authentication), which degrade significantly against adversaries who can grind through tedious steps at scale. Hannah draws her shortlist from the four surviving kinds.